When Claude Code reports that its continuation didn't run after a claude.ai usage limit wait, the remedy is to send a prompt yourself, since the wait is over at that point. The message appears when the prompt meant to resume the task never got to the model. One cause is a failure on the way there; the other is a `UserPromptSubmit` hook that blocked it. This concerns automatic continue, which resumes interrupted tasks after a limit reset in Claude Code v2.1.234 and later.